Feature-flag fetching in Claude Code usually resolves a missing flag-gated feature by the second session, since flags fetched from Anthropic are saved on the machine. Some setups break that pattern, and sessions after the first also start without freshly fetched flags. Two examples are a clean environment on every run, such as a CI container, and a gateway token with no API key, where `ANTHROPIC_AUTH_TOKEN` is the only credential and `ANTHROPIC_BASE_URL` points at a host other than Anthropic's. These are examples, not a complete list.